Teachers using a curriculum-building app see a blank banner where "Now: Drafting lessons" should be. The developer tried to read a stage title from the event that announces each new stage of the agent's job, and no title is there.

In Claude Managed Agents (beta), `workflow_run.phase_started` marks the start of a phase of a dynamic workflow run. It carries `workflow_run_id` and `workflow_run_phase_id`, and it has no name. Names arrive earlier, on `workflow_run.created`, whose `phases` list gives each declared phase an `id`, a `name` and a `description`.

The developer saves a map from `id` to `name` for each run when `created` arrives, then looks up `workflow_run_phase_id` in it. Today that value is always a phase's `id` in `phases`, but the API doesn't promise this, so when the lookup misses, the banner falls back to showing the id.